`/v1/sessions/{session_id}/resources` is the collection path for resources attached to a Claude Managed Agents (beta) session, such as `file` and `github_repository` resources. A `GET` on it lists them. Appending a resource ID addresses a single resource, and the HTTP method selects the action: `GET` retrieves, `POST` updates and `DELETE` removes the resource from the session.

```http
GET    /v1/sessions/{session_id}/resources
GET    /v1/sessions/{session_id}/resources/{resource_id}
POST   /v1/sessions/{session_id}/resources/{resource_id}
DELETE /v1/sessions/{session_id}/resources/{resource_id}
```